**`BetaManagedAgentsDeletedCredential`**

`BetaManagedAgentsDeletedCredential` is the object that the Claude API's beta Delete a Credential endpoint returns. It serves as confirmation that a credential was deleted from a vault, and it has three fields:

- `type`, which is `"vault_credential_deleted"`.
- `vault_credential_id`, the deleted credential's unique ID.
- `id`, which is deprecated in favor of `vault_credential_id`.